**We run Claude Platform on AWS. Where do I get an audit log of Skills API calls?**

Turn on AWS CloudTrail data events. On Claude Platform on AWS, auditing Skills API requests relies on the cloud provider's logs, and CloudTrail data events are the ones to enable.

The Skills API is the set of endpoints under `/v1/skills` for creating and managing Agent Skills and their versions, for example `GET /v1/skills/{skill_id}` and `DELETE /v1/skills/{skill_id}`. Agent Skills are folders of instructions, scripts, and resources that extend Claude, and the feature is stable on Claude Platform on AWS. To audit your team's requests to those endpoints on that platform, enable data events in CloudTrail.